# Lab: tighten an agent's tool permissions, then undo it

This lab uses `ant apply` (Anthropic's `ant` CLI, 2.18.0 or later) on a Claude Managed Agents project with one agent and one deployment, both already applied.

The deployment names its agent and environment by paths relative to its own file, and `ant apply` fills in the IDs:

```markdown
---
# deployments/nightly.md (reference fields only)
agent: ../agents/summarizer.md
environment_id: ../environments/cloud.yaml
---

Summarize yesterday's activity.
```

**Part 1: tighten.** In `agents/summarizer.md`, which runs `claude-sonnet-5-6`, change the policy from `auto` to `always_ask`, so that tool calls wait for approval:

```yaml
    default_config: {permission_policy: {type: always_ask}}
```

```sh
ant apply deployments/nightly.md
```

Passing the deployment is sufficient, since the files it references are applied too, in dependency order. The agent gains a new version, and the deployment is updated within that run.

**Part 2: undo, the wrong way.** Removing the `default_config` line, or replacing its value with `{}`, looks like a revert. Avoid both. With the key gone, the plan can show no change while `always_ask` stays in force. A later, unrelated update to the agent can also reset the key to its default with no mention in the plan.

**Part 3: undo, the right way.** Put the full value back and apply again:

```yaml
    default_config: {permission_policy: {type: auto}}
```

The rule covers the default value as well: to return a nested key to its default, write that default out. Keys under `metadata` behave differently, and deleting one does remove it.